A doctoral student on the Pro plan opens Settings to look at what Claude has saved about her thesis. Two repeated notes have become one, and her old defense date now sits lower down under a heading she never wrote. This is Claude's background review of memory, the saved context that it carries between chats.

On Pro, Max, and Ultra plans, Claude reviews a user's memory from time to time. It links related notes, merges duplicates, and moves outdated lines under a History heading in the same note. It doesn't add new facts. She can still review and edit her memory in Settings whenever she likes, and pausing or resetting memory stops the background review.